Kenji, an operations assistant at a lead-generation company, has a spreadsheet of new offers and another of edits to existing campaigns. Entering them one at a time in Voluum, the company's tracking platform, would take his afternoon.

The Voluum plugin for Claude lists five bulk CSV tools. Two are for creation:

```
bulk_create_landers_csv
bulk_create_offers_csv
```

Three are for updates:

```
bulk_update_campaigns_csv
bulk_update_landers_csv
bulk_update_offers_csv
```

For Kenji's new offers, the matching tool is `bulk_create_offers_csv`; for his campaign edits, it is `bulk_update_campaigns_csv`. Landers and offers each have a bulk create tool and a bulk update tool. Among these five, campaigns appear only under updates, and the plugin separately lists `create_campaign`. Because the plugin acts on his behalf against the live Voluum API with his own OAuth login, Kenji should check his spreadsheets before asking for a bulk change.